A volunteer who looks after a charity's website has just connected Claude to Agility CMS for the first time. He isn't sure which account is linked or where to begin.

For that moment, the Agility CMS plugin for Claude includes a skill called `get-started`. It is used in three cases: when the user is new to Agility CMS in the chat, when the user asks to get started or set up, or right after the Agility CMS plugin is connected. The volunteer's situation matches at least the first and the third. The skill confirms the connected account, which answers his question about which login is in use, and it helps him pick an instance of Agility CMS to work in. Checking the account matters because the plugin works with the user's own Agility account permissions.